Code that reads only the first piece of Claude's answer can miss content once references to documents are switched on, because the Claude API may return the answer in several pieces. Loop over all of them: any one can pair a statement with a list of supporting references. To display a document name beside a reference, look up its number in the full list of documents from your request, counting from 0. In the citations feature, these pieces are text blocks and that number is the document index.